**The `effort`-then-model sequence on the Claude API**

`effort` and model tier are the levers for workloads where thinking and tool calls dominate cost and the eval has headroom (quality to spare above the bar). They are applied in this order:

1. Lower `effort`.
2. Check whether a newer model exists in the same tier.
3. Drop one model tier and sweep `effort` again.

Every step down trades capability directly for savings, so each move is a single notch, measured against the eval.